**Setting up a Claude Tag metrics routine**

A Claude Tag routine, meaning a task that Claude Tag runs on a schedule, can post key metrics from a connected data warehouse as a chart, for example every morning. Include two details when you request one. Name the format you want, which keeps each post short, and name the time zone that the schedule should use.